**The stop procedure for a workload authorization grant**

The stop procedure for a workload authorization grant (beta, self-hosted Claude Managed Agents) has four steps:

1. Remove the MCP server's entries and toolsets from the agent and from each subagent that any of its versions lists. New calls fail, though a running call can finish.
2. Have the authorization server refuse those agents and revoke their tokens.
3. Restart your servers. Until all have restarted, a held token works again if the entry comes back.
4. Revoke any other vault credential for that MCP server where it was issued.

The agent is stopped, but its author can use other allowed agents.